**Q: What outputs does the Claude Security GitHub Action expose?**

There are three: `skipped`, `report` and `receipt`. The action, published at `anthropics/claude-plugins-official/plugins/claude-security`, sets `skipped` to `true` in two cases. One is a run that passes without reaching a verdict. The other is every run that was given the input `report`, which means a job that only drafts and posts suggested fixes from an earlier job's scan.

The output `report` is meant for that second job. In a two-job workflow, the first job scans and the second receives this value as its `report` input. The output `receipt` is for the workflow step named `Receipt`. A passing job with `skipped` set to `true` therefore does not carry a scan verdict of its own.